**Briefing: what the General Translation connector can reach, and when it asks first**

*Subject.* General Translation describes itself as an AI localization platform for software teams. Its connector for Claude, found on the Claude marketplace, brings a user's General Translation projects into a Claude conversation so that apps, docs and files can be translated and localized there.

*Access.* Use begins with the user signing in to their own General Translation account and approving the access that Claude receives. That account sets the boundary. Claude can only reach the organizations and projects the account can, so an organization or project the user cannot open is closed to Claude too.

*Confirmation.* Two kinds of tool ask for confirmation before they run: those that publish content and those that change files.

*Publishing.* Through the connector, Claude can publish translations on the General Translation CDN, the platform's content delivery network, and it can also unpublish them. Publishing falls under the confirmation rule, so a request to put translations on the CDN prompts for confirmation before the tool runs.

*Google files.* A Google Drive integration extends translation to three Google formats: Docs, Slides and Sheets. The connector's tool list has two tools named for this integration, `get_google_drive_context` and `get_google_drive_translation_status`.